A wholesale florist has described the report she wants in one sentence. She would like to check that it was understood correctly without sitting through a review of every setting.

The report-builder skill, part of Anthropic's Small Business plugin, limits this step to a single confirmation. Claude shows the resolved spec, meaning the report's metrics, grouping, comparison, period and cadence, in a compact block and asks once before building. It does not walk her through the spec field by field, because an owner who described the report in one sentence expects one answer. Suppose the florist replies that she wants sales grouped by customer instead of by product. Claude applies that correction and proceeds to build the report without asking her to confirm a second time.